If nobody has created or changed an attestation (a recorded statement about a security control) since recording of Security posture activities started for your organization, there is nothing to return, because earlier changes are not held. You can test this by confirming that your organization is one that has these activities, asking a person to attest to a control, waiting a while and querying again. Until then, the Compliance API Activity Feed responds with an empty `data` array, which is valid.